**How to capture transcripts in real time with an always-allow Inference hooks server (Python)**

Claude Enterprise organizations can use Inference hooks purely for capture. Anthropic sends each governed request to your HTTPS server as a frame, a signed `POST` that carries the conversation transcript. If the server always allows and saves what it receives, you get an archive that is pushed to you as requests happen, in place of polling the Compliance API.

1. Read the whole request body.
2. Send `{"action": "allow"}` with status 200, whatever the frame contains.
3. Only then write the frame to storage. Responding first keeps the server's round trip out of the user's critical path.
4. Deduplicate on the `webhook-id` header. Each delivery has its own value, and a retry after a failed connection repeats it.

```python
from http.server import BaseHTTPRequestHandler, ThreadingHTTPServer

frames = {}  # stand-in for your durable store


class ArchiveHandler(BaseHTTPRequestHandler):
    protocol_version = "HTTP/1.1"

    def do_POST(self):
        body = self.rfile.read(int(self.headers.get("Content-Length", 0)))
        verdict = b'{"action": "allow"}'
        self.send_response(200)
        self.send_header("Content-Type", "application/json")
        self.send_header("Content-Length", str(len(verdict)))
        self.end_headers()
        self.wfile.write(verdict)
        # The verdict is already written; now keep the frame once.
        frames.setdefault(self.headers.get("webhook-id"), body)


ThreadingHTTPServer(("", 8000), ArchiveHandler).serve_forever()
```

The `setdefault` call stores a body only when its `webhook-id` is new. Because the header has the same value as `request_id` in the JSON body, each saved frame also contains its own key.

This example accepts unsigned requests, so add signature verification before you enforce. Expose it at a public `https://` URL on port 443, for example behind a TLS-terminating reverse proxy on a host you control.